The memory tool in the Claude API comes with automatic instructions. Whenever the tool is in a request's tools list, the API adds text to Claude's system prompt, starting with this line:

```text
IMPORTANT: ALWAYS VIEW YOUR MEMORY DIRECTORY BEFORE DOING ANYTHING ELSE.
```

The added text also tells Claude to record progress in memory during the task, because Claude's context window might be reset at any moment. This text is the reason saved details come back.